If a company reports earnings without giving guidance, the earnings update should say so outright and offer its own outlook drawn from the results and commentary. Where guidance exists, the work is different: the new figures are set against the earlier guidance, internal estimates and Street estimates, the assumptions underneath them are identified, and their credibility is judged from the company's record of sandbagging or beating. Both branches make up Step 8 of the earnings-analysis skill, part of the earnings-reviewer plugin in Anthropic's financial-services repository.